The Bash result's `content` list, which holds a `file_id` for every file captured from the output directory `$OUTPUT_DIR`, is not passed to Claude by the Claude API's code execution tool. The tool description does tell Claude to share files by copying them into that directory. When your application relies on a particular file, prompt Claude to copy it and list the directory in one command, so the listing confirms the capture:

```bash
python /tmp/make_report.py && cp /tmp/report.pdf "$OUTPUT_DIR/" && ls "$OUTPUT_DIR"
```